An agency that wants to stop users on its network from signing in to Claude for Government with a different agency's account can do so at its own network proxy. The administrator has the proxy insert a list of permitted tenants, as a header, into each request leaving the network. When a request authenticates as a tenant that the list doesn't include, Claude for Government turns it away. This mechanism is called tenant restrictions, and the network team that runs the proxy or secure web gateway configures it.